`plugin_errors` and `plugin_warnings` are lists in the report returned by Validate Plugin Marketplace Repository (Plugins API, Claude Enterprise organizations only). Each error entry has `name`, `error` and `error_code`; each warning entry has `name` and a `warnings` list of `error_code` and `message`:

```json
{
  "plugin_errors": [
    {"error": "error", "error_code": "marketplace_sync_plugin_missing_manifest", "name": "name"}
  ],
  "plugin_warnings": [
    {"name": "name", "warnings": [
      {"error_code": "marketplace_sync_zipball_symlink_dangling", "message": "message"}
    ]}
  ]
}
```

An example value for the separate `manifest_error_code` field is `marketplace_sync_manifest_not_found`.